**I'm worried that async tools on the Claude API break preserved thinking. Won't sending a "running" placeholder and then a late result fail the prefix check?**

Neither one fails it. With async tools, a slow call is answered immediately with `status: "running"`, and its result is sent later. Both the running result and the late result pass preserved thinking's prefix check, so the normal async flow in your manual loop is safe in that respect.

Failures can come from edits instead, for example adding or editing the wait tool entry, or editing a result that comes before a response with a thinking block. What happens after a failed check depends on the model, so don't assume one outcome for all Claude models.